After profiling his support-ticket router, which runs on the Claude API, a developer concludes that a small model will probably be cheapest. To save a few runs, he plans to begin his model and effort comparison at the smallest tier.

The profile he took is the round-0 diagnostic: output-token share, turns per task and effort sensitivity. It decides where eval repeats get spent and never where the search starts. The staircase walk over the model × effort grid always enters at the highest cost-plausible new-generation tier at low effort, then moves down a tier on a pass and right to higher effort on a fail. Starting at the bottom would leave two uphill directions after a fail. He can act on his forecast by budgeting repeats for the bottom rows while keeping the standard entry cell.